For a multi-agent pull request review at a chosen effort level, Claude Code users run `/code-review <level> <pr#>`; for a quick single pass, they run `/review <pr>`. An MCP server config that sets `url` without `type` produces an error recommending `"type": "http"`, where it once reported "command: expected string". The return of `/review` to single-pass mode and the clearer MCP error both shipped in Claude Code 2.1.202.